**Troubleshooting: sharing a Claude artifact isn't working**

**I can't change sharing settings on my phone.**
Claude for iOS and Claude for Android don't allow it. Open the artifact in Claude on the web or Claude Desktop. An artifact made in a chat, from a template, or in Claude Code stays private to you until you share it.

**There's no "Share" button.**
A legacy artifact, made in a chat, displays "Publish" or "Share & copy link" instead. Live artifacts, which are Claude Cowork artifacts made before August 19, 2026, have separate sharing rules.

**I don't see the option to invite an outsider by email (beta) on Team or Enterprise.**
The setting **Email invitations outside your organization**, in Organization settings > Artifacts, has to be on. Its default is on for Team and off for Enterprise. Ask an Owner or Primary Owner. An Enterprise Owner can turn on **Email invitations within your parent organization** instead, which allows invitations only to colleagues in your company's other organizations.

**The Share menu says this artifact can't be shared by invitation.**
Email invitations aren't possible for an artifact that connects to other websites. They are also blocked when an uploaded file is still being checked or didn't pass the check.

**The person I invited never got an email.**
They may not have had a Claude account with that address, and Claude doesn't reveal to you whether one exists. An account under the invited address is required before they can open the artifact. Ask them to create it, remove the existing invitation, and invite them again.